**Q: Which tools on the retiring QuickBooks connector deal with profit and loss, cash flow or industry comparisons? I need the exact names.**

The tool list for "[Retiring] Intuit QuickBooks", the Claude connector that stops working in January 2027, includes seven tools in those areas:

- `profit-loss-generator`
- `profit-loss-quickbooks-account`
- `cash-flow-generator`
- `cash-flow-quickbooks-account`
- `benchmarking-against-industry`
- `benchmarking-quickbooks-account`
- `industry-recommendation`

Profit and loss, cash flow and benchmarking each appear twice, and one name in each pair ends in `-quickbooks-account`. All seven are written with hyphens. The listing gives the names only and does not describe what each individual tool does.